Between 5 and 10 metrics is the range to aim for on a product dashboard; at 50, nobody is helped. Metrics that miss the cut are not discarded but moved to a detailed report. One test for inclusion is whether the team can influence the number, and anything it has no way to act on stays off the dashboard. "Fewer metrics, more insight" and "Actionability" are the names that the metrics-review skill in Anthropic's product-management plugin gives these two principles.